A developer at an online tutoring business runs lessons as Zoom Video SDK sessions rather than ordinary meetings. She wants live audio from those lessons on her server, and she was about to copy a setup written for meetings, OAuth credentials included. For Zoom Realtime Media Streams (RTMS) with the Video SDK, the `zoom-rtms` skill in the partner-built Zoom plugin gives a different setup:

1. Go to marketplace.zoom.us -> Develop -> Build App.
2. Choose **Video SDK App**.
3. Use the SDK Key and SDK Secret, not the OAuth Client ID/Secret.
4. Add the events `session.rtms_started` and `session.rtms_stopped`.

Three things therefore differ from meetings and webinars: the app type is a Video SDK App rather than a General App, the credentials are the SDK Key and SDK Secret, and the event names begin with `session`.